A marine biologist, Dr. Haugen, writes all her analysis scripts in Python and wants her first AI agent project to look familiar. If she chooses Python, the `/new-sdk-app` command, part of the agent-sdk-dev plugin in Anthropic's claude-plugins-official repository, plans the Claude Agent SDK project around two options for initializing the package manager. It creates a `requirements.txt`, or it runs:

```bash
poetry init
```

Configuration files are optional for Python and are created only if needed. The starter file is `main.py`, which holds a basic query example with proper imports and basic error handling. The command also asks Claude to use modern, up-to-date syntax and patterns from the latest SDK version. Dr. Haugen can state during the tooling question whether she prefers pip or poetry.